**Adopt it or send it again**

A travel agency's pipeline lost the response while updating its itinerary plugin. It has listed the plugin's versions through the Claude Platform Plugins API and narrowed them to those newer than the `latest_version_id` recorded before the upload. Now it must decide.

If one of those versions is yours, meaning that `created_by` is an `api_actor` with your key's `api_key_id` (and `release_notes` match, where the key is shared), continue with it. No further upload is needed.

If none is yours, send the Create a version request again. One risk remains: the first attempt may turn out to be stored after all, leaving the plugin with two identical versions. A single version cannot be deleted, so the pipeline should be able to cope with a duplicate in the list.